Case movement across rounds is tempting to chase. The builder of a knitting-pattern explainer on the Claude API sorts her per-round score file by biggest drop and wants the next prompt edit to target the top five rows.

She is hill-climbing on an eval, meaning she runs it, changes the app and reruns it. Her cases are split into train cases, which may be studied, and held-out test cases, which measure the real gain. `trajectory/scores.tsv` records how every case moved, test rows included. Letting a test row's movement shape the next proposal leaks the held-out signal, even though no transcript was read.

The fix is to filter the file to rows whose id is in `_state.json.train_ids` first, and only then choose focus cases. The analyzer subagent that proposes changes also gets the instruction "Do not reference test cases."